**What goes in the prompt when asking Claude for an impact report?**

Cover five things: your role and organization, the readers, the data you are uploading, the sections you want, and the design quality and tone. For example:

"I'm the Program Director at a nonprofit offering after-school tutoring. This annual impact report goes to our board, major donors, and foundation funders. I'm uploading enrollment, attendance, pre/post test scores, volunteer hours, and our financial summary. Include an executive summary, data visualizations, narrative sections, demographics, a financial overview, and next year's goals. Use sophisticated design that matches professional nonprofit reports. Keep the tone confident, authentic, and mission-focused."

Adding scale helps set the scene for Claude, such as 347 students served across three locations.